**Q: I'm rendering agent replies from a Claude Managed Agents session and assumed they were always plain text. One reply contained a block that wasn't. What is it?**

It is a redacted block. In the beta Managed Agents API, an agent's response arrives as an `agent.message` event, which you can fetch with `GET /v1/sessions/{session_id}/events`. Its `content` is an array that can hold two kinds of block: `BetaManagedAgentsTextBlock` for regular text, and `BetaManagedAgentsRedactedBlock`, a placeholder for content withheld by Anthropic model policy.

Your renderer should handle both kinds as it iterates over `content`. Besides `content`, the event has `type`, `id` and `processed_at`, the last being the timestamp when the response was generated.